**Worked example: a game master whose abilities unlock during play**

A text adventure uses Claude Haiku 5.5 on the Claude API as its narrator. That model has preserved thinking, meaning each `thinking` block's `signature` ties it to the system prompt, tools and messages that preceded it. The game exposes one generic dispatcher tool and names the callable actions in the prompt:

```python
def build_system(player):
    return "You narrate the game. Actions you may dispatch: " + ", ".join(player.unlocked)
```

When the player unlocks `open_portal`, the `tools` array is unchanged, yet the system prompt differs from the one already sent. With a dispatcher design, adding or removing any action is a system prompt edit. The fix renders the prompt once per conversation and announces changes by appending:

```python
messages.append({"role": "user", "content": "You can now call open_portal."})
```

Two related spots turn up during the same read.

*Planning mode.* Before a boss fight the game enters a mode that replaces `tools` with a shorter list and swaps in a tactical prompt. Both swaps rewrite sent content. The append-only version withdraws tools through `tool_removal`, restores them through `tool_addition`, and delivers the tactical instructions as another appended message.

*Mods.* Community plugins register tools when they load, so `tools` can change between the first and second request. Connected MCP servers, permissions and feature flags would cause the same drift, as would dynamic text rendered into a tool's description or schema.

The optional `prefix_diff.py --scan` has patterns near this territory: tool lists mutated after session start, an opening message rebuilt from state, and timestamps or environment reads in prompt builders. Its hits are regex leads, so the developer reads each one and confirms it with the pair diff of consecutive requests or the API's response.